**Worked example: reading an on-demand compaction response from claude-opus-5-6**

On-demand compaction is a beta Claude API feature, enabled with the header `compact-2026-09-04`, that summarizes a conversation when the application asks. A developer compacts a short chat about a recipe app's data model and gets this response:

```json
{
  "id": "msg_013Zva2CMHLNnXjNJJKqJ2EF",
  "type": "message",
  "role": "assistant",
  "model": "claude-opus-5-6",
  "content": [
    {
      "type": "compaction",
      "content": "Summary of the conversation: the user is designing the data model for a recipe app. The entities agreed so far are Recipe, Ingredient, Step, and RecipeIngredient, which holds the quantity and unit. The user then asked for field names for Recipe.",
      "signature": "EuYBCkQY..."
    }
  ],
  "stop_reason": "compaction",
  "usage": {
    "input_tokens": 0,
    "output_tokens": 0,
    "iterations": [{ "type": "compaction", "input_tokens": 144, "output_tokens": 276 }]
  }
}
```

The `content` array has one element, the `compaction` block. Its inner `content` string is the readable summary, and `signature` sits beside it. The developer stores the block untouched, since later requests must send it exactly as received.

Under `usage`, the top-level input and output counts are 0. The summarization work, 144 tokens in and 276 out, is reported in the `iterations` entry of type `"compaction"`.

Had the developer streamed this call, the same block would have come complete inside one `content_block_start` event, closed by `content_block_stop`, with no `content_block_delta` events and possibly some `ping` events before or between the two.

To continue, the developer deletes the summarized messages, puts the block at the front of `messages`, and adds the next turn behind it. Claude then receives the summary where the earlier messages had been.